**Our pipeline treats `budget_reached` as an error and starts the whole job over in a new session. Is that necessary?**

It isn't, because `budget_reached` marks a pause and does not mean the session failed. When a Claude Managed Agents session (beta header `managed-agents-2026-04-01`) reaches its budget, the spend cap set at creation, it waits in `idle`. Its files, tool state and conversation are all preserved, and the container still holds what the agent wrote before the cap fired. The session's usage shows everything spent up to that point. Nothing has to be rerun: raise the cap above the consumed cost with `sessions.update`, and the interrupted turn resumes on its own.